`Open work: <company>` is the private page on which the Claude for Manufacturing plugin keeps three blocks between conversations: `## Dashboards` for dashboard URLs, `## Open inquiries` with one line per paused RFQ, and `## Sourcing events`, the supplier tracker. It also stores the files those blocks point to:

```
inquiries/<customer-slug>-<rfq_reference>.intake.txt
sourcing/<event-id>/<supplier-slug>.bid.txt
decision.txt
```

These are the paused intake forms, bid records and selection records. The page is used in Claude Code and Cowork alike whenever the artifact tools exist, so a new chat picks up where the last one stopped. Its readable view shows references and states, never a price.